Game developer Marek blocked Claude Code's sandboxed commands from reading his home directory, and now his asset build fails because it can't open the textures in `~/assets`. He would like that folder back without exposing the `license.key` file inside it.

`sandbox.filesystem.allowRead` handles the first half. It is an array of path strings, unset by default, that makes specific paths readable again inside a region blocked by `sandbox.filesystem.denyRead` or hidden by default. In his user settings, `~/.claude/settings.json`, Marek writes:

```json
{
  "sandbox": {
    "filesystem": {
      "denyRead": ["~/", "~/assets/license.key"],
      "allowRead": ["~/assets"]
    }
  }
}
```

The second half follows from how the two lists combine in Claude Code. A `denyRead` entry, whether exact or wildcard, keeps blocking reads inside a broader `allowRead` directory, so the textures open and the key file stays closed.